**Failing test first: bug fixes with Claude**

Writing the failing test first is the bug-fix procedure in Claude Academy's AI-native SDLC playbook. It has three steps:

1. Ask Claude to reproduce the bug as a test, run it, and confirm it fails for the reason you expect.
2. Commit that test.
3. Only then ask Claude to make the test pass without editing it.

A hook, an automated control that here blocks edits to test files, enforces the restriction in the last step. A test that existed before the fix, and that the agent couldn't rewrite, is proof the bug is gone.